**Design note: IAM setup for scheduled agents on Claude Platform on AWS**

Scheduled deployments let a Claude Managed Agents agent start sessions on a cron schedule, and they are in beta on Claude Platform on AWS. Each run there creates its session as an IAM role in our AWS account. Three separate grants make that possible.

| Grant | Where it goes | What it allows |
|---|---|---|
| Trust | The role's trust policy | Service principal `aws-external-anthropic.amazonaws.com` may call `sts:AssumeRole` and `sts:SetSourceIdentity` |
| Run permissions | The role | `aws-external-anthropic:CreateSession`, `sts:GetWebIdentityToken`, `sts:TagGetWebIdentityToken` |
| Caller permission | The principal that sets the role on the agent | `iam:PassRole` on that role |

The caller grant has to be written explicitly, as none of the managed policies provides `iam:PassRole`. The role also has to be in the same AWS account, which rules out a role kept in another account.

**Order of provisioning.** The role comes first, the agent second and the deployment last. Agent creation is the only moment at which the role can be assigned, through the `execution_identity` field:

```json
{"type": "aws_role", "role_arn": "arn:aws:iam::123456789012:role/example-role"}
```

The Claude Console cannot assign this role, so our provisioning does not use it for this step.

**Existing agents.** An agent created without a role cannot be given one afterward, and creating a deployment for it returns a 400 error. For each such agent that should run on a schedule, we create another agent with the role and deploy that one.